Money decides the order of the actions, and ease does not. The headline, for its part, names the problem. Those two features define how a growth pulse report should be shaped, and a fictional July report illustrates them: leads rise 38% while revenue rises only 4%, the opening line points to losses at the quote stage, and the most valuable fix is listed first. This invented example appears in the output template of the growth-pulse skill in Anthropic's Small Business plugin.